**Change plan: moving Claude Platform on AWS callers from SigV4 to API keys**

On Claude Platform on AWS, a principal can authenticate with AWS SigV4 or with an API key. The API key path depends on one IAM action, `aws-external-anthropic:CallWithBearerToken`, which maps to no API route and does not bind to a workspace ARN. Before the switch, sort your roles by the kind of policy they hold.

**Roles on AWS managed policies need no edit.** `CallWithBearerToken` is named in `AnthropicReadOnlyAccess`, `AnthropicInferenceAccess` and `AnthropicSelfHostedEnvironmentAccess`. `AnthropicLimitedAccess` picks it up by including every `AnthropicInferenceAccess` action, and `AnthropicFullAccess` covers it with `aws-external-anthropic:*`.

**Roles on the minimal synchronous-inference policy need an added statement.** That custom policy allows `CreateInference`, `CountTokens`, `GetModel`, `ListModels` and `GetWorkspace` (each prefixed `aws-external-anthropic:`) on one workspace ARN, and it was written for SigV4. Add an `Allow` for `CallWithBearerToken` with `Resource: "*"`. If the service must also enumerate workspaces, the account-scoped `ListWorkspaces` needs a separate `Allow` on `"*"` too.

**Roles isolated to one customer's workspace need the two-statement form:**

```json
{
  "Version": "2012-10-17",
  "Statement": [
    {
      "Effect": "Allow",
      "Action": "aws-external-anthropic:*",
      "Resource": "arn:aws:aws-external-anthropic:us-west-2:123456789012:workspace/wrkspc_01AbCdEf23GhIj"
    },
    {
      "Effect": "Allow",
      "Action": "aws-external-anthropic:CallWithBearerToken",
      "Resource": "*"
    }
  ]
}
```

The wildcard looks as though it already contains the bearer-token action, but its `Resource` is a workspace ARN, so it does not grant it. Enabling API key authentication is the whole job of the second statement. For any role that stays on SigV4 only, leave that statement out.